# Cutover sheet: a fast mode workload going from Claude Opus 5.5 to Claude Fable 5.2

Fast mode is normally requested with `speed: "fast"` in a Messages API request. How Claude Fable 5.2 handles it depends on where the workload runs. Clear two gates first, then edit each target.

## Gate 1: retention

An organization under a legacy zero data retention (Legacy ZDR) arrangement starts here, before it touches code. It either enables 30-day retention for the workspace or confirms eligibility with its Anthropic account team.

## Gate 2: capacity

Look up the rate limits for `claude-fable-5-2`. They are separate from those of `claude-opus-5-5`, and each tier allows fewer tokens. Traffic that Claude Opus 5.5 absorbs may exceed them, so compare before production moves.

## Edits by target

| Where requests go | What to do with `speed: "fast"` |
|---|---|
| A platform or hosting option where fast mode is listed as available for the model, such as the Claude API | Keep it, and re-baseline cost against fast mode prices |
| Claude in Microsoft Foundry (deployments hosted on Anthropic) | Remove it, and send requests to a `claude-fable-5-2-fast` deployment |
| Claude Managed Agents | Remove it |
| Any other platform or hosting option | Remove it |

Microsoft Foundry is the exception to watch. Fast mode exists there, but you select it by choosing the deployment, not by setting a parameter.

## The beta header

Claude Fable 5.2 doesn't need `fast-mode-2026-02-01`. On the Claude API, leaving it in place does no harm, because requests that include it keep working.

## Prices on the Claude API

Fast mode for Claude Fable 5.2 costs $16 USD per million input tokens and $80 USD per million output tokens. Claude Opus 5.5 in fast mode costs $8 USD and $40 USD.